Elias wants his Model Context Protocol (MCP) server to expose a Rust project's files, each with a friendly label and a small picture, and he needs a complete sample of the reply. This MCP 2026-07-28 `ListResourcesResult`, the result of a `resources/list` request, shows one:

```json
{
  "resultType": "complete",
  "resources": [
    {
      "uri": "file:///project/src/main.rs",
      "name": "main.rs",
      "title": "Rust Software Application Main File",
      "description": "Primary application entry point",
      "mimeType": "text/x-rust",
      "icons": [
        {
          "src": "https://example.com/rust-file-icon.png",
          "mimeType": "image/png",
          "sizes": ["48x48"]
        }
      ]
    }
  ],
  "nextCursor": "eyJwYWdlIjogM30=",
  "ttlMs": 600000,
  "cacheScope": "private"
}
```

The single resource has a `uri`, a `name`, a human-readable `title` and a 48x48 PNG icon. Beside the array, `nextCursor` signals that more results may be available, `ttlMs` hints at 600000 milliseconds of freshness, and `"private"` restricts cached reuse to the same authorization context. Elias substitutes his own paths and icons.